**Where `2026-10-21` goes in a Get User request**

The value `2026-10-21` appears in the Claude API reference's sample call for fetching an organization member through the beta Get User endpoint, `GET /v1/organizations/users/{user_id}`. It is sent as a header, not as part of the URL path. The header that carries it is `anthropic-version`, a string header that Get User lists as optional rather than required.

```bash
curl https://api.anthropic.com/v1/organizations/users/$USER_ID \
    -H 'anthropic-version: 2026-10-21' \
    -H "Authorization: Bearer $ANTHROPIC_API_KEY"
```